**Letter to a colleague starting a homework helper on Claude Opus 5.6**

Dear Imke,

You asked which thinking options your first PHP prototype needs. Here is what I would tell anyone using the Anthropic PHP SDK.

Start from adaptive thinking, the recommended extended thinking mode for Claude 4.6+ models. In this mode Claude works out dynamically whether a problem calls for reasoning and how much. A complete request is short:

```php
$message = $client->messages->create(
    model: 'claude-opus-5-6',
    maxTokens: 16000,
    thinking: ['type' => 'adaptive', 'display' => 'summarized'],
    messages: [
        ['role' => 'user', 'content' => 'Solve: 27 * 453'],
    ],
);
```

On your model, the `type` half of that array changes nothing. Thinking is always on for Claude Opus 5.6, Claude Sonnet 5.6 and Claude Opus 5.5, so dropping `thinking:` and sending `['type' => 'adaptive']` are equivalent there.

The `display` half is the reason to keep the line. You want students to see how an answer was reached, and `'display' => 'summarized'` is the opt-in that returns the thinking text as a summary. Leave it out and Opus 4.7+, Sonnet 5+, Fable 5/5.1/5.2 and Mythos 5/5.1/5.2 use the omitted default, so the thinking text arrives empty.

The reasoning comes back as an `Anthropic\Messages\ThinkingBlock`. Show `$block->thinking` in your "how I solved it" panel. The same object has `$block->signature`, an opaque string that your code has no need to interpret. Students will ask follow-up questions, and whenever you pass a thinking block back in such a multi-turn conversation, its signature has to be preserved verbatim. Make sure your session storage does not trim or rewrite it.

Best,
Radu